**Before and After: Marketing Reporting With the Supermetrics Claude Connector**

Layer is a 25-person Norwegian agency and a customer of Supermetrics, the marketing data company whose Claude connector lets marketers query live campaign data in conversation. Anthropic's case study sets Layer's results beside changes Supermetrics reported across its customer base.

| Task | Before | With the connector |
|---|---|---|
| Client report at Layer | 10 hours of manual spreadsheet work | 20 minutes, 17 of them spent dropping finished data into the client's Google Sheet |
| Annual media plans at Layer | Too time-consuming to build thoroughly | Standard practice, with Claude pulling historical cross-channel results directly into Layer's templates |
| Pacing checks (per Supermetrics) | A monthly scramble | Daily, delivered in Slack |
| Optimization (per Supermetrics) | Weekly | Daily |

The "before" column reflects a problem that Supermetrics founder and co-CEO Mikael Thuneberg summarized as follows: "Dashboards are fixed: they answer the questions their designer anticipated, and nothing else." Questions outside a dashboard's design meant waiting on a technical colleague or doing export-and-reconcile work manually.

Layer did not switch immediately. Morten Kleven, a digital marketing strategist at the agency, spent weeks validating Claude's output on live marketing data before the integration was rolled out to clients. "When using AI for client reporting, trust is everything," Kleven said. "I have not found a single hallucination or incorrect data point."

Supermetrics also reported that anomaly alerts caught a click-through drop before a client asked about it. By its account, solo marketers and small teams who never had a data specialist got the same capabilities as everyone else.